Three allowed sentiment values, a list of issues and a list of team assignments can all be requested from Claude without writing a schema. The prompt names the keys and notes what each holds:

```text
output in JSON format with keys: "sentiment" (positive/negative/neutral), "key_issues" (list), and "action_items" (list of dicts with "team" and "task")
```

Writing the request this way is a case of specifying the output format. Structured outputs is the better tool on Claude Platform once the JSON has to follow a schema, except where a schema is not flexible enough.